If a Claude Agent SDK agent runs from a subfolder and ignores the project `settings.json` stored one level up, the reason is that this file has no parent-directory fallback. The SDK reads it only from the `.claude/` folder inside the working directory. That working directory, which determines where project-level inputs are found, comes from the `cwd` option, or from the process's current directory if you do not set `cwd`.